Cost optimization is a recipe in the Advanced Techniques category of the Claude Cookbooks (GitHub repository anthropics/claude-cookbooks), stored at `cost_optimization/cost_optimization.ipynb`. It works through a cost optimization checklist on an agent. Two quantities are measured along the way, pass rate and cost per task, and the aim is to find the Pareto-optimal configuration.